A scientist sharing a busy GPU machine fears that his design session could be cut off halfway and leave him with nothing. The design brief of Binder Gauntlet, Anthropic's Claude Code skill for de novo miniprotein binders, plans for that:

```
Save a first complete version of designs.csv, models/ and report.md early and keep them
current, so that if anything stops the session I still have a usable panel.
```

The full set of requested outputs is `designs.csv` with one row per design, one model file per design under `models/`, `report.md`, the gauntlet's validation dossier `dossier.md` with its per-design CSV, and the scripts Claude writes, kept under `jobs/` with their logs. The report covers the site, what was run, how the designs were chosen and what a protein scientist should verify before ordering anything.

The brief also asks Claude to batch candidates so that each tool run loads a model once.